**Projects in Claude: the basics**

A project in Claude is a self-contained workspace with its own chat history and its own knowledge base. Inside one, a person can upload documents, provide context, and hold focused chats with Claude. Every user can create projects, including people on free Claude accounts, although a free account is limited to five projects.

Two versions exist: the classic version, described here, and a new version that is in beta and rolling out in stages.

A classic project gives Claude context in two ways. The first is project knowledge: documents, text, code, or other files uploaded to the knowledge base, which Claude uses to understand the background of each chat in that project. The second is project instructions, which are defined per project and tailor Claude's responses. An instruction might ask for a more formal tone, or tell Claude to answer from the perspective of a particular role or industry.

How much knowledge a classic project can handle depends on the plan. On the paid plans (Pro, Max, Ultra, Team, and Enterprise), Claude turns on Retrieval Augmented Generation (RAG) mode by itself when project knowledge approaches context limits. RAG mode expands capacity by up to 10x while maintaining response quality. Free accounts do not get this expansion.

Claude Duet can also work with projects, and the user picks which projects it sees. One restriction applies: Claude Duet cannot message classic projects.